`400 no non-archived thread is waiting on tool_use_id` means tool confirmations were sent one at a time and raced in the assistant-ui × Claude Managed Agents quickstart; they must be batched into a single `events.send`. An Approve click that does nothing likely comes from two servers on port 3000 or a raced confirmation. Check `lsof -ti:3000 -sTCP:LISTEN`, look for a 400 on `/confirm`, and re-open the chat to re-fold the current `requires_action`. When the Allow/Deny gate reappears after a click, the optimistic settle rolled back because `/confirm` failed, and the response body names the real error.